**`bootstrap_url`**

`bootstrap_url` is a manifest key of the Claude Office add-in that points to an HTTPS endpoint the customer hosts. At startup the add-in fetches per-user JSON from that endpoint, which can include provider keys, `mcp_servers` and `skills`. Values in the response override the manifest's values for that user. The add-in fetches the URL exactly as written. The key is one of those passed to `build-manifest.mjs` in the `claude-for-msft-365-install` plugin.